IT-dependent manual controls are manual controls that rely on the completeness and accuracy of system-generated information, according to the audit-support skill in Anthropic's finance plugin. The skill gives four examples: management review of a system-generated exception report, supervisor review of a system-generated aging report to assess reserves, reconciliation using system-generated trial balance data, and approval of transactions identified by a system-generated workflow.